At a board meeting, a director asks Sunita, the chief revenue officer of a staffing company, a blunt question: how far along is her sales team with AI, and what would it take to get further? She has anecdotes from reps but no structured way to place the organization.

Anthropic's guide "Building an AI-native revenue organization," announced in an article of the same name on September 15, 2026, includes a tool for that question. It contains a maturity model, which Anthropic describes as "showing where your organization stands today and what it takes to reach the next level." The guide's subject is rolling out Claude across a sales organization. Sunita can use the model for both halves of the director's question: first to locate her team's current position, then to see what reaching the next level requires.